When a reminder feature in Sofia's language-tutoring app sent notices at the wrong hour, a contractor shrugged and said the AI had written that part. Sofia wants a clear principle for who answers for such code.

The 4D Framework for AI Fluency, taught in Claude Academy's AI Fluency for Builders course, supplies one in its Diligence competency. Diligence means owning the final result fully, regardless of the role AI played. For builders it covers responsibility, testing, and accountability for what they ship.

Under that principle, the reminder feature belongs to the people who released it, however much of it AI drafted. Sofia's team tests it and stays accountable for it. Diligence joins Delegation, the decision about what AI handles, in the outer loop that guides bigger choices about when and how to use AI.